Claude in Microsoft Foundry shipped with the full Messages API when it launched for Azure customers on November 18, 2025. The features that Anthropic named in the launch were extended thinking, prompt caching, PDF support, the Files API, Agent Skills, and tool use. Prompt caching was included in both its 5-minute and its 1-hour form.